# Troubleshooting: `Marketplace source '<source>' is blocked by enterprise policy` in Claude Code

**Symptom.** Claude Code refuses `/plugin marketplace add`, an `update`, or a plugin install and prints `Marketplace source '<source>' is blocked by enterprise policy`. A marketplace is a catalog that Claude Code installs plugins from.

**Cause.** Your administrator set `blockedMarketplaces` or `strictKnownMarketplaces` in your organization's managed settings, and the location you named isn't permitted. `strictKnownMarketplaces` is an allowlist, and `blockedMarketplaces` is a blocklist.

**Diagnosis.** The rest of the message tells you which kind of policy refused the command.

| Text in the message | Meaning |
| :- | :- |
| `Allowed sources: <list>` | The `strictKnownMarketplaces` allowlist caused the block, not the blocklist. |
| `No external marketplaces are allowed.` | The `strictKnownMarketplaces` allowlist is empty. |
| A `Tip:` that the shorthand assumes github.com | The allowlist permits a git host by hostname, but the `owner/repo` shorthand you passed points at github.com. |

**Fix.** Ask your administrator to allow the marketplace source, or add one of the allowed sources that the message lists.

The `Tip:` case may need no policy change. If the repository lives on your organization's internal host, add it again with its full URL at the Claude Code prompt:

```text
/plugin marketplace add git@git.example.com:owner/repo.git
```

The full URL names the internal host directly, whereas `owner/repo` is read as a github.com repository.